**example-plugin (claude-plugins-official)**

The example-plugin is a comprehensive example plugin kept at `plugins/example-plugin` in Anthropic's claude-plugins-official GitHub repository. It demonstrates the ways a plugin can extend Claude Code, and it covers three extension options: skills, legacy commands, and MCP servers, which connect external tools through the Model Context Protocol. It sits in the repository's `/plugins` folder, which holds internal plugins developed and maintained by Anthropic.